When an authorization server fetches a Client ID Metadata Document, the fetch itself is something that needs protection from abuse. The Model Context Protocol (MCP) authorization specification dated 2026-07-28 therefore says that a server making these fetches SHOULD take a particular class of attack into account. That class is Server-Side Request Forgery, abbreviated SSRF, and implementers find it described in the OAuth Client ID Metadata Document specification under its heading on SSRF attacks.